**Limiting what a coordinator and its subagents spend together**

A developer who wants to bound the cost of delegated work in Claude Managed Agents (beta) cannot assign one allowance to the coordinator and another to each subagent. All threads, the separate conversations in which those agents run, spend from one pool. If the coordinator and a worker are served by different models, each one's usage counts against the pool at its own model's price. That shared pool is the session budget, whose amount is expressed in cents ("500" is $5).